**Does Claude make up the title and link in a citation?**

*I want to show document names and links under each answer. Are those values in Claude's citations generated, or can I match them against my own records?*

They are your values. When Claude cites a `search_result` block in the Messages API, the resulting `search_result_location` citation takes `source` and `title` from the search result you supplied. If you sent `https://docs.company.com/quickstart` with the title `Getting Started Guide`, the citation carries those strings. The source need not be a URL either: any stable string works, including an internal identifier such as `kb://article-1234`.

Mind the types when you parse. In the citation, `source` is a string, while `title` is a string or null, so your display code should cope with a null title.